**MCP Task (Claude Managed Agents)**

An MCP Task is a background job in Claude Managed Agents. An MCP server can run a long call as an MCP Task, and the job can run for up to 24 hours. While it runs, the agent keeps working and keeps replying to the user's messages. Anthropic announced the capability in beta on December 9, 2026.